Support agents on Leila's team keep a text file of long instructions that they copy into a chat with Claude whenever they want a ticket summarized. Leila, the team's developer, wants agents to start that routine with one action, and only when they choose to.

Prompts in an MCP (Model Context Protocol) server are designed for this. A prompt is a predefined workflow, and it is user-controlled: the user decides when it runs. Users trigger prompts through direct actions such as clicking a button, selecting a menu option, or using a slash command. Leila can define the summary routine as a prompt and tie it to one of those actions, so the timing stays with each agent.